Lucia, a data analyst, loads a spreadsheet-cleanup workflow from a connected server. Her assistant pauses to ask whether this workflow may run code on her machine and use the tools it lists. She already approved a different workflow from the same server and finds the question redundant.

The workflow is a skill, a directory with a `SKILL.md` file and optional supporting files, delivered through the MCP Skills extension (`io.modelcontextprotocol/skills`). Her assistant is the host, and hosts MUST treat skill content as untrusted input. Host-side code execution and permission grants such as `allowed-tools` require explicit per-skill user approval.

A skill cannot grant itself permissions by listing them, and approval of one skill does not carry over to another. Lucia has to approve the cleanup skill itself before its code runs. Host support for the extension is still being implemented.